The provider credential step finishes sign-in to an Enterprise Admin Console organization in the Claude for Microsoft 365 add-in, after the member authorizes in the browser. For a gateway, the member enters the admin's token; for Foundry, the API key; each is followed by "Continue". For Vertex AI, they enter a client ID and secret, select "Continue", sign in with their work Google account, select "Copy sign-in code", and paste the code into the add-in. Bedrock needs no entry because the add-in uses the Microsoft work account. Another Office app that asks for a login needs the login, authorization, and credential steps repeated there.